**Keeping a key pressed for a set time with the Claude API**

Sometimes a key has to stay down for a while instead of being tapped. The Claude API's beta computer toolset has an action for this, which keeps a key or key-combination held for a stated duration. Keys are written exactly as they are for the `key` action, so a name like "Page_Down" or a combination like "ctrl+s" follows the same syntax in both. The action's `name` is `"hold_key"`, and `BetaComputerHoldKeyInput` is the object that describes its input.

```json
{ "text": "Page_Down", "duration": 5 }
```